**One container, one work item, outside Python**

In the sandbox-per-session pattern of self-hosted Claude Managed Agents (beta), a poller on the host claims work and starts a container that handles just that item. A TypeScript image builds a worker on `/workspace`, where `controller` is aborted on SIGTERM or SIGINT, and invokes `handleItem()`. A Go image does the equivalent with a cancellable `ctx` and `HandleItem`.

```typescript
const worker = new EnvironmentWorker({ client, workdir: "/workspace", signal: controller.signal });
await worker.handleItem();
```
```go
worker := environments.NewEnvironmentWorker(client, environments.EnvironmentWorkerOptions{Workdir: "/workspace"})
worker.HandleItem(ctx, environments.HandleItemOptions{})
```